**How do I push an updated version of a skill I already uploaded to the Claude API?**

Send the new files to the Create Skill Version endpoint, `POST /v1/skills/{skill_id}/versions`. The `skill_id` in the path names the existing skill, and the request body carries the files for the new version as `multipart/form-data` under the parameter `files[]`. Those files have to sit in one top-level directory with a SKILL.md file at its root. On success the Claude API responds with a `SkillVersion` object whose `type` is `"skill_version"` and whose `id` identifies the version you just created. One constraint applies to updates: the upload must resolve to the same skill `name` that was set when the skill was first created.